To have an Agent Skills request on the Claude API work in a container that already exists, specify that container's ID. Leave the ID out and the platform creates a new container for the request. This behavior is the isolation constraint of the code execution container, the environment in which both Anthropic's pre-built Skills and your custom Skills execute.